**Briefing: Organization Webhooks and Telemetry Workspace Lists**

Two groups of endpoints in the Claude beta API manage an organization's webhook endpoints and the workspaces attached to its telemetry destinations.

*Webhook endpoints.* The collection lives at `/v1/organizations/webhooks`, where `POST` creates an organization webhook endpoint and `GET` lists them. An individual endpoint at `/v1/organizations/webhooks/{webhook_endpoint_id}` accepts three methods: `GET` to retrieve it, `POST` to update it and `DELETE` to delete it. An update leaves any field that was not sent as it was.

*Signing secrets.* An endpoint's signing secret is replaced with this call:

```
POST /v1/organizations/webhooks/{webhook_endpoint_id}/regenerate_signing_secret
```

Two warnings apply. The old secret stops working immediately. The new secret appears only in the response to this request, so it has to be captured from there.

*Telemetry workspace lists.* A telemetry destination is an OpenTelemetry destination registered for the organization, and it has a workspace list. Three calls manage that list:

```
GET    /v1/organizations/telemetry_destinations/{destination_id}/workspaces
POST   /v1/organizations/telemetry_destinations/{destination_id}/workspaces/{workspace_id}
DELETE /v1/organizations/telemetry_destinations/{destination_id}/workspaces/{workspace_id}
```

The `GET` returns the workspaces on the list with the newest entry first. The `POST` adds one workspace and the `DELETE` removes one, each identified by the `workspace_id` in the path.